**Q: A friend says `tool_choice` is completely broken on Claude Mythos 5.1. If that's so, how would I ever get reliable arguments for my tools?**

That overstates it. From the September 1, 2026 launch of Claude Mythos 5.1 and Claude Fable 5.1, two `tool_choice` types were unsupported on both models: `any` and `tool`. A request using either one got a 400 error. The other two types, `auto` and `none`, were unchanged.

Reliable arguments come from different features. To guarantee that tool inputs conform to your schema, use strict tool use or structured outputs. Search your code for requests that set `tool_choice` to type `any` or `tool`, and change them before pointing them at `claude-mythos-5-1` or `claude-fable-5-1`.